Beyond the supported Opus, Sonnet and Haiku models, seven more model IDs work with the `auto`, `always_ask` and `always_allow` permission policies of Claude Managed Agents (beta). Four of them are `claude-mythos-preview`, `claude-mythos-5`, `claude-mythos-5-1` and `claude-mythos-5-2`, which are Mythos models. The remaining three are `claude-fable-5`, `claude-fable-5-1` and `claude-fable-5-2`, the Fable models.